**Netomi's ADX in numbers: scale, speed and cost**

Netomi's Agentic Digital Experience (ADX) adapts a brand's full website to each visitor. These figures, from Anthropic's customer story on Netomi, explain why latency and cost shaped the design.

**About 6.4 million and more than 2.2 billion.** The first number is the chat visits per year that Netomi handles for one airline, and the second is the visits across that airline's digital experiences. Both come from Netomi President Justin Wexler, who said the company works with the world's two largest airlines, this carrier being one of them.

**More than 10 billion.** One of the largest banks in the world receives that many visits a year on its website alone, according to Netomi Founder and CEO Puneet Mehta, who said Netomi was bringing ADX to it. He used the bank to explain why Netomi does not run a frontier model on every page view: the latency and economics of such models "weren't designed for continuous reasoning at the speed and scale of the web." Netomi instead optimized when and how a frontier model reasons, so the model is not working through the bank's entire business context every time something changes.

**Sub-second and less than 10%.** The reported result is adaptation to each customer's activity in under a second, at less than 10% of the cost of sending every interaction through a frontier model live.

**Speed and cost in model testing.** Mehta said Claude Opus 5.5 performed strongly when Netomi evaluated models in Cortex, the Claude-powered interface in its ADX Studio product, with attractive speed and economics relative to Netomi's existing models. For Cortex's most demanding reasoning, Netomi was working toward making Claude Fable the default.